Typing two keys like `jj` in INSERT mode and having them act as Escape is possible in Claude Code. The setting that defines this mapping is `vimInsertModeRemaps`. A developer sets it in the user file `~/.claude/settings.json`, and an organization can set it in managed settings. Those are the only two scopes, so project and local settings files don't accept the key.